**Working out what `f1_1` means on a form**

A field name like `f1_1` says nothing about what belongs in it, but the label printed beside the box does. In a W-9 example from the PDF Viewer plugin, viewing page 1 shows that `f1_1` is next to "Name", `f1_2` is "Business name" and `c1_1` is the "Individual" checkbox. The `/pdf-viewer:fill-form` command instructs Claude to decode cryptic names this way, matching labels to bounding boxes on every page with fields and then filling by name. The page images come from `interact` → `get_screenshot`.